The full price list for Claude models, Claude Platform's Pricing page (https://platform.claude.com/docs/en/about-claude/pricing), includes prompt caching rates. Those rates depend on the model, so each one should be read for the model in use. For Claude Sonnet 5, as one case, a 5-minute cache write costs $2.50 per million tokens (MTok), a 1-hour cache write costs $4 per MTok, and a cache read costs $0.20 per MTok.